While drawing a data-flow diagram for a pilot, a solutions architect asks where health record data travels once an agent looks something up. For mcp-server-fhir, the experimental FHIR connector in the anthropics/healthcare repository, the diagram has two legs.

The first leg is the FHIR API traffic. Because mcp-server-fhir runs as a subprocess on the user's own machine, that traffic goes directly between the process and the electronic health record (EHR) system.

The second leg begins when a tool returns its result. Tool results handed back to the calling agent become part of that agent's conversation with its LLM provider. The server's README says to handle that leg "under the appropriate agreement for your deployment", and it adds: "This README is not compliance advice." The architect therefore draws a direct line from the local process to the EHR and a separate line from the agent to the LLM provider.